conversion-tracking-validator is a skill in HireOtto Marketing Skills, a Claude marketplace plugin made by HireOtto. It validates the health of conversion measurement, compares activity and investigates regressions across whichever GA4, Google Ads and Google Tag Manager (GTM) connections are relevant and available. The skill works with any one of those servers or with a combination of them.